Seeing old code next to its replacement makes it clear how a line written for the 0.x Anthropic Python SDK has to look under 1.x. Such before/after pairs exist for every breaking change in that upgrade, together with the command that upgrades the package itself. Both are found in one guide on GitHub, `MIGRATION.md`, on the `main` branch of `anthropics/anthropic-sdk-python`.